**We run Claude Desktop as a third-party deployment and need credentials for several environments. Do we have to install a separate credential helper script for each one?**

No, one script can cover them. For third-party (3P) deployments, Claude Desktop v2.110.0 (2026-09-15) added `inferenceCredentialHelperArgs`, a list of arguments that the app passes, in order, to the script named by `inferenceCredentialHelper`. You install a single script and give each environment's configuration its own argument list, so the script can tell which environment it is serving. Order matters, since the arguments arrive in the sequence you list them. When `inferenceCredentialHelperArgs` is unset, the script runs with no arguments, just as it did before that release.